**Q: Voluum plugin for Claude: it signs in as me and touches my real account, correct?**

Correct. The Voluum plugin in the Claude marketplace uses your own Voluum OAuth login, which means that you authorize the connection by signing in with your own account on Voluum, the performance-marketing tracking and analytics platform. The plugin then acts on your behalf, and it does so against the live Voluum API. Its listing states both points in one sentence: "Uses your own Voluum OAuth login and acts on your behalf against the live Voluum API." When you ask Claude to run a report or manage an automation rule through the plugin, that request goes to the live API under your login.